**Q: Claude Tag doesn't follow one of our team's conventions. Does each of us have to correct it every time?**

No. When Claude Tag misses a pattern your team follows, save the correction to memory with `remember for this channel`. The correction goes into the channel's notes, so everyone in that channel benefits from it going forward.

This covers how your team checks work as well as how it produces it. If your team always compares figures against a particular file before sharing them, that habit is worth saving. Channel notes apply to every thread in the channel, so the correction reaches later tasks there too.